Priya, a platform engineer, is writing Terraform for a new workspace and wants to know what choices she has for where copies of its transcripts end up.

In the Anthropic Terraform provider, which is in public beta, the `anthropic_beta_workspace` resource answers this with `inference_data_privacy.transcripts_storage`. That attribute decides where copies of the workspace's transcripts and its cases (Anthropic's safety findings about those transcripts) go. It has three optional nested attributes: `external`, `internal` and `none`.

With `external`, the copies go, once the attach takes effect, to the External Storage named by `external_storage_id`. With `internal`, there is no External Storage, so no copies are made. If Priya omits `transcripts_storage`, her new workspace gets `internal`; an existing workspace would keep its current value.

```terraform
inference_data_privacy = {
  transcripts_storage = {
    external = {
      external_storage_id = anthropic_beta_external_storage.example_beta_external_storage.id
    }
  }
}
```